`cloud_recording:read:recording_settings` is the granular OAuth scope for getting Zoom meeting recording settings, and `cloud_recording:update:recording_settings` is the one for updating them, according to the granular scopes reference in the partner-built Zoom plugin of Anthropic's knowledge-work-plugins repository. Two further read scopes cover analytics for a meeting or webinar recording: `cloud_recording:read:recording_analytics_details` and `cloud_recording:read:recording_analytics_summary`. All four are listed with `:admin` and `:master` variants as well.